Added Docker Compose hosts on an MCP tunnel in Claude Enterprise keep using the first install's certificate authority (CA) after you set up a second install with a new certificate option. Each one has to be moved once the second install passes the setup page's tool call test. Remove the host using its own name and directory, then add it again from the second install, which is the new first host.